**For my agent's final summary turn I keep the tool list in the request and flip tool choice to `none`. That drops the hidden tool prompt, right?**

No. On the Claude API, a request that provides at least one tool carries the automatic tool use system prompt, and `tool_choice` of `none` has the same token count as `auto`. On Claude Haiku 5.5 that is 286 tokens for either value, and on Claude Opus 4.8 it is 290 for either value. The tool names, descriptions and schemas that you left in `tools` also still count as input tokens. The only stated case of 0 additional system prompt tokens is a tool choice of `none` in a request that provides no `tools` at all.